The request setting `speed: "fast"` asks the Claude Messages API for fast mode, a faster inference configuration of the same model. On a model that supports it, such as Claude Opus 5.5, a request that runs at fast speed comes back with `usage.speed` equal to `"fast"`. On a model without fast mode support, the API answers with an error. Claude Opus 4.6 is a special case: with the `fast-mode-2026-02-01` beta header the request succeeds at standard speed, except on Claude Models on Google Cloud (Anthropic managed), where it returns a `400` error.